**`disallowed_tools` entries naming `TaskOutput` or `BashOutput`**

In the Python Agent SDK, a `disallowed_tools` entry for `TaskOutput` or its alias `BashOutput` has no effect once Claude Code is at v2.1.277 or later, because that version removed the tool. The same holds for a deny rule that names either one. Claude Code ignores the entry and emits no warning about it.

```python
from claude_agent_sdk import ClaudeAgentOptions

# Both entries are ignored, with no warning
options = ClaudeAgentOptions(disallowed_tools=["TaskOutput", "BashOutput"])
```